Claude for Teachers, Anthropic's product for planning differentiated lessons and coaching teachers on their daily lessons, is free for verified US K-12 educators. The free offer has three parts to its condition: the person works as an educator at the K-12 level, is in the United States, and has been verified. The product is already available to educators who meet that description.